Phase 6, titled "Verification & Calculations", is a mandatory step of `earnings-preview-single`, a skill in the partner-built S&P Global plugin in Anthropic's financial-services GitHub repository. The skill produces a 4-5 page HTML earnings preview for one company. In Phase 6, Claude uses bash `cat` commands to read back every intermediate file saved under `/tmp/earnings-preview/` during research, then performs its calculations from that clean data. The stated aim is data integrity: the work rests on files rather than on compressed conversation context.

```bash
cat /tmp/earnings-preview/financials.csv
```